SEP-2596 (created 2026-04-17) introduces a process and does not change Model Context Protocol (MCP) behavior. It assigns a Deprecated state and an earliest removal to two features that were already informally deprecated: the HTTP+SSE transport, and the `includeContext` values `"thisServer"` and `"allServers"` of `sampling/createMessage`. Neither had a stated removal date, so making the timeline explicit does not shorten any commitment that implementers were given.